The managing editor of a life science journal suspects that rival titles are picking up the strongest manuscripts that authors post publicly before review. He would like to see which of those manuscripts ended up with a particular competitor.

In Claude, the bioRxiv connector answers this with its `search_publisher_articles` tool. The tool filters published preprints, meaning preprints that later reached a peer-reviewed journal, by specific journal or publisher. It does so using DOI prefixes, the leading part of a DOI: 10.1126, for example, is the prefix for Science. The editor can give the prefix in his prompt: "Track preprints that were published in high-impact journals with DOI prefix 10.1126 (Science)". Repeating the request with other prefixes gives him a competitive analysis of which journals publish from the preprint pool.